**I'm reading a transcript and can't find the compact boundaries anywhere. Are they just not exposed?**

They are exposed, but you have to ask for them. By default, `getSessionMessages()` in the TypeScript Agent SDK returns only user and assistant messages, because `options.includeSystemMessages` is `false`. Set it to `true` and system messages, such as compact boundaries, come back alongside the others:

```typescript
import { getSessionMessages } from "@anthropic-ai/claude-agent-sdk";

const messages = await getSessionMessages(sessionId, {
  includeSystemMessages: true
});

const systemMessages = messages.filter((msg) => msg.type === "system");
```

In this snippet, `sessionId` is the session's UUID. A message with `type: "system"` appears only when that option is `true`, so the same filter finds nothing on a default call.